Two siblings compare notes over dinner. One teaches piano and pays for her own Claude subscription, and the other runs IT for a logistics company that has Claude for its staff. Both use Microsoft 365, and each asks whether Claude will be able to pull whole documents for them instead of just the text.

Anthropic's changelog entry "Request full Microsoft 365 files" described the ability as rolling out on Pro, Max, and Ultra plans, and to eligible organizations on Team and Enterprise plans. In every case it arrives through the Microsoft 365 connector.

The piano teacher is covered by the rollout if her plan is Pro, Max, or Ultra. Her brother's company needs a Team or Enterprise plan and must also be an eligible organization. For either of them, Claude can request full files only in Claude apps that can save files.